**A workspace that every service account belongs to**

When you assign a default workspace to an app in the Linked billing beta, archived workspaces are ruled out, and so is any workspace that lacks the operator service account as a member. One workspace in each Claude organization is always available for this purpose because every service account, including your operator, has membership in it. It is the built-in workspace named **Default**.